**The same artifact ID shows up on several messages. Duplicates?**

*My Compliance API export has one artifact `id` repeated across three assistant messages in a single claude.ai chat. I was going to dedupe on `id`. Any reason not to?*

Compare the `version_id` values first. An artifact is a versioned document that the assistant generates or updates, and it can be revised over several assistant turns in one chat. Get chat messages, the Claude Enterprise Compliance API endpoint, reports each revision under the unchanged artifact `id` with a new `version_id`. Deduplicating on `id` alone would collapse separate revisions into one record. To keep the history, group entries by `id` and store one record per `version_id`.